**Connect workload**, on the Workload identity page of the Claude Console (`platform.claude.com/keys/workload-identity`), opens the wizard that creates the bootstrap `org:admin` federation rule for Workload Identity Federation. Create one rule for your automation workload, and set its OAuth scope to `org:admin` under **Advanced rule options**. The wizard then either creates a new service account with the Admin organization role or asks you to choose an existing admin service account as the rule's target.